`POST /v1/organizations/plugins/{plugin_id}/versions` in the Claude Enterprise Plugins API adds a version to an existing plugin and returns the new version object. It requires an Enterprise Admin API key with the `write:plugins` scope, and it works on organization-owned plugins in a `manual` marketplace. A member-owned plugin returns `403`. A plugin in a marketplace synchronized from Git returns `400`, and the change has to be made in the repository instead.